**Include order in Zoom Meeting SDK for Linux headers**

Some headers in the Zoom Meeting SDK for Linux don't include their own dependencies, which can produce undefined type errors for names like `AudioType` or `time_t`. The Zoom plugin's Linux guide suggests three things to try: put standard library includes such as `<ctime>` and `<cstdint>` before the SDK headers, include related SDK headers in dependency order, and check which header defines the missing type.

```cpp
#include <ctime>
#include <cstdint>
#include "zoom_sdk.h"
```